**Q: I'm hooking my Gmail up to Anthropic's Email Agent Demo and was told I need an "app password". Is there anything to switch on in my Google account first?**

Yes, 2-Factor Authentication has to be on, because it is required for app passwords. Go to the Google Account Security page at myaccount.google.com/security, click "2-Step Verification", and follow the setup. After that you can generate the App Password, the 16-character password that Gmail requires in place of your regular one when the Email Agent Demo connects over IMAP. The demo, an email client built by Anthropic on Claude and the Claude Code SDK, reads that password from `EMAIL_PASSWORD` in its `.env` file. It stores the value in plain text and should only be run locally.